Digitizing a box of letters takes a museum's archive assistant many minutes per batch. Its developer reasoned that a pause is "in progress" too, so his draft code replies to the pause request from `claude-opus-5-6` with an in-progress status.

Async tools on the Claude Messages API don't allow that. A running result (`status: "running"`) suits the slow scan call, but the answer to a `wait` call can never be one. It is an ordinary `tool_result` block, placed in the next `user` message. Late results, which are further `tool_result` blocks for earlier async calls, travel in that same message:

```json
{
  "role": "user",
  "content": [
    { "type": "tool_result", "tool_use_id": "toolu_02", "content": "A result arrived." },
    { "type": "tool_result", "tool_use_id": "toolu_01", "content": "Scanned 48 pages." }
  ]
}
```

Here `toolu_02` is the `wait` call and `toolu_01` is the scan. A final result needs no `status`.